An upgrade to a hospital's electronic medical records often breaks traditional data extraction and integration workflows, which are brittle and differ widely from one system to the next. A company working across hospitals therefore wanted a method shielded from those inconsistencies and independent of fragile, site-specific processes. That account comes from Andrew Crowder, Carta Healthcare's Vice President of Engineering and CISO, quoted in Anthropic's case study on Carta's use of Claude for clinical data abstraction.